An indie developer's bot joins every test meeting she hosts, and a prospective customer asks for a demo next week in the customer's own Zoom meeting. She wonders if her current setup will carry over.

It will not, according to the bot-authentication reference in the partner-built Zoom plugin for Claude. The reference lists using development credentials for external meetings as a common mistake: Zoom Meeting SDK development credentials only work for the developer's own account. Joining external meetings requires production credentials, and getting them involves a 4-6 week review. Her tests passed because the meetings belonged to her own account. A review of that length will not finish by next week, so she can host the demo from her own account and apply for production credentials now.